Priya handles deployments for a small agency. A colleague has handed her a meeting poll app that runs inside Zoom, and she has to prepare the server settings before launch. She wants the complete list of values to set.

The in-meeting apps guide in the partner-built Zoom plugin, kept in the GitHub repository anthropics/knowledge-work-plugins, lists four environment variables for a Zoom App, meaning an app that appears within the Zoom meeting interface:

- `ZOOM_APP_CLIENT_ID`
- `ZOOM_APP_CLIENT_SECRET`
- `ZOOM_APP_REDIRECT_URI`
- `SESSION_SECRET`

The first two hold the Marketplace App Credentials. The redirect URI is the server URL followed by `/auth`, and the session secret is a random string for cookie signing. Priya sets all four names exactly as written.